A bakery owner who drafts menus with Claude hears from his nephew that company websites store advertising data in the browser. He asks what such data does on Anthropic's sites and whether claude.ai depends on it.

Anthropic calls these Marketing cookies, and they are not necessary to deliver its Services. Their job is to help market the Services more effectively to users whom Anthropic, its service providers and its business partners believe may be interested. They also supply aggregated reporting and let Anthropic know when marketing content has been shown to a user.

The baker can control how and when his personal data is shared or used by opening the overflow menu of claude.ai and clicking "Settings > Help > Your privacy choices", or by enabling global privacy controls in his browser. Necessary cookies are a separate category and cannot be refused.